**`content_scan.assessment` and `content_scan.status` as review triggers**

`content_scan` holds a plugin's scan result in the Claude Enterprise Plugins API, and two of its fields trigger review in a security inventory. Flag an `assessment` of `warn`, `fail` or `unknown`. Flag a `status` of `errored` as well, since such a scan has no `assessment`. A `null` `reason` on it persists while the compliance configuration that prevented the scan is in place, so the flag repeats each run. Omitting `warn` amounts to accepting every failed scan allowed in claude.ai, because those can be reported as `warn`.